A developer at a retailer runs his Claude agents through Google Cloud, in the Anthropic managed setup. He wants to inspect one earlier change to a stored note and is already signed in with `gcloud` application default credentials.

For Google Cloud (Anthropic managed), the beta Retrieve a Memory Version call goes to `claude.googleapis.com`. The project and workspace ID sit in the URL, the location is `global`, and the usual memory store path follows `/invoke`:

```bash
curl https://claude.googleapis.com/v1/projects/$ANTHROPIC_GOOGLE_CLOUD_PROJECT/locations/global/workspaces/$ANTHROPIC_GOOGLE_CLOUD_WORKSPACE_ID/invoke/v1/memory_stores/$MEMORY_STORE_ID/memory_versions/$MEMORY_VERSION_ID \
    -H 'anthropic-version: 2026-10-21' \
    -H 'anthropic-beta: agent-memory-2026-07-22' \
    -H "Authorization: Bearer $(gcloud auth application-default print-access-token)"
```

The bearer token is the access token that `gcloud` prints. He gets back one memory version, the record of a single change and who made it.